`stream.Err()` is where a failure shows up when reading Claude Message Batches API results in the Go SDK. `client.Messages.Batches.ResultsStreaming` returns only a stream, with no accompanying `err`. The caller defers `stream.Close()`, advances with `stream.Next()`, takes each result from `stream.Current()`, and calls `stream.Err()` after the loop.

```go
stream := client.Messages.Batches.ResultsStreaming(ctx, batch.ID, anthropic.MessageBatchResultsParams{})
defer stream.Close()
for stream.Next() {
    fmt.Println(stream.Current().CustomID)
}
if err := stream.Err(); err != nil {
    log.Fatal(err)
}
```